**Q: Our finance lead keeps asking me what each department will spend once everyone has Claude Cowork, and honestly I don't have a good answer. Is there some way to keep costs under control by team?**

The feature to look at is group-level spend caps, one of the enterprise features for deploying Claude Cowork. As the name indicates, the cap is a limit on spending that applies at the level of a group. According to Anthropic, these caps give an organization predictable per-team costs "without limiting individual productivity." Anthropic makes that claim for its on-demand webinar "Deploying Claude Cowork across the Enterprise — with PayPal," which walks through spend caps alongside role-based access controls, usage analytics, OpenTelemetry support and admin controls over connectors and tools.